A sports club's volunteer developer, Luis, is testing a program that joins coaching calls and grabs the picture. Two attempts to enter fail with different errors, and on the third the program gets in but receives no images.

The Zoom plugin's Windows Meeting SDK quick reference, published in `anthropics/knowledge-work-plugins`, covers all three cases. `MEETING_FAIL_PASSWORD_ERR` means the meeting password was wrong or none was provided. `MEETING_FAIL_MEETING_NOT_EXIST` means the meeting number is invalid, so Luis should verify that it has 10-11 digits. When no video frames arrive, the fix is to call `StartRawRecording()` and `Subscribe()` after joining the meeting. Starting the raw recording looks like this:

```cpp
// After successfully joining meeting
IMeetingRecordingController* recordingCtrl = meetingService->GetMeetingRecordingController();
recordingCtrl->StartRawRecording();
```